Sofia leads a backend group that writes everything in Go. She is packaging the team's Claude Code setup as a plugin and wants problems in `.go` files reported to Claude after each edit, rather than having teammates paste errors into the chat.

A language server declared in the plugin does this. In the manifest, `.claude-plugin/plugin.json`, an inline `lspServers` config runs `gopls` for `.go` files:

```json
{
  "lspServers": {
    "go": {
      "command": "gopls",
      "args": ["serve"],
      "extensionToLanguage": { ".go": "go" }
    }
  }
}
```

The outer `go` is the server's name. `command` names the binary, `args` carries `serve` as an argument, and `extensionToLanguage` maps the `.go` extension to the LSP (Language Server Protocol) language ID `go`. The optional `diagnostics` field defaults to `true`, so Claude Code pushes diagnostics into context after edits without further configuration.